An IT administrator who supports a regional restoration contractor is asked to approve a new connection between the company's estimating software and an AI assistant. She first wants an inventory: how many operations does the connection expose, and which parts of the business do they touch?

The Verisk XactRestore plugin, which connects Claude to Verisk's XactRestore, provides 18 tools. Their names sort into a few areas. Three concern jobs, such as SearchRemodRestorationRoofingJobs. Two concern projects, including CreateRemodRestorationProject. Five handle estimate rooms or areas, for example UpdateEstimateRoomOrArea. Seven deal with construction line items, among them AddConstructionLineItemsToEstimate. The remaining tool, GetCompany, covers company information. Each name begins with a verb: Search, Get, Create, Update, Duplicate, Archive or Add. She can record all 18 from the Tools list on the plugin's Claude marketplace listing.